The on-call phone at a restaurant group rang three afternoons last month because a Claude adoption import got a 400 error when asking for yesterday's numbers. Each time, a manual rerun later succeeded.

In the Claude Enterprise Analytics API, engagement and adoption data (user activity, summaries, projects, skills, connectors) typically has a 1-day lag, but no fixed arrival time holds. Exact freshness varies by query, and data comes later on days when an upstream data pipeline runs late. Requesting a date that is not yet available returns a 400 error whose message names the most recent available day.

The import should read that error, record the named day as the current limit, and retry later without paging anyone. An alert makes sense when data is missing well past the typical lag. That usually indicates a data pipeline failure on Anthropic's side, and a gap that persists should go to support.